**Why would Claude run `head -100` on a file from my Agent Skill? I assumed that anything it reached through a link got read top to bottom.**

That assumption can fail for nested references, where a file is linked from another referenced file and not from `SKILL.md` itself. In that situation Claude might read the file only partially, using a command such as `head -100` to preview it. The result is incomplete information, since whatever lies past the preview goes unseen.

Check how the file is reached. If the path runs through an intermediate document, add a link to it straight from `SKILL.md`. Keeping all references one level deep from `SKILL.md` ensures that Claude reads complete files when it needs them.